# Design note: the boundary of `refuse` in Claude Desktop SSH remote sessions

In an SSH remote session, Claude Desktop runs Claude Code on another machine, the host. Setting `sshHostSandboxUnavailable` to `refuse` in Claude Desktop's configuration stops Code sessions on a host where the sandbox from the organization's policy can't start. The setting governs whether a session starts. It doesn't place everything on the host inside the sandbox, so a design should account for four gaps.

**Activity before the exit.** A host that ends up refused is still contacted. Claude Desktop connects, installs Claude Code, and MCP servers and `SessionStart` hooks may run before Claude Code exits.

**Programs outside the sandbox.** The host's MCP servers, hooks, `!` commands, and the session's terminal all run unsandboxed. The terminal case includes commands that Claude itself runs there.

**The account and its repositories.** The setting offers no protection against the SSH user, against settings in that user's account, or against settings in a repository.

**Excluded commands.** Anything listed in Claude Code's `sandbox.excludedCommands` falls outside the sandbox. Where Claude Code reports such commands under `refuse`, Claude Desktop displays the `overridden` warning and lets the session go on.

To find sessions that began under `refuse` yet run without a confirmed sandbox, read the `refuse_set` attribute on the collector event `desktop_ssh_sandbox_check_failed`. It is `true` when Claude Desktop sent the requirement along with the session's start, and it is absent in every other case. Two such cases are a session through a launcher that locates Claude Code itself and a process that was already running when the key was set.